**What changes with a non-default stack in the long-horizon coding agent demo**

Replacing Lambda means writing a new deploy workflow, because the existing `deploy-infrastructure.yml` assumes CDK + Lambda. Replacing Vite means updating the build step of `deploy-preview.yml`, and replacing DynamoDB may mean adding VPC config to the CDK stack. These three adjustments apply when a user departs from the suggested defaults, which are a React + Vite + Tailwind frontend and a Lambda + DynamoDB + CDK backend. The defaults are only suggestions, and Claude Code is told to accept whatever the user picks. The guidance is in the new-project path of CLAUDE.md in Anthropic's archived riv2025-long-horizon-coding-agent-demo repository.